**Comparison: three Claude Managed Agents archetypes that deliver a report or document**

Among the agent patterns in `examples-bank.md`, a file of Anthropic's launch-your-agent skill for Claude Code, three end in a written deliverable. The file calls the first build of each a v0.

| | Data analyst | Document-producing analyst | Recurring compliance / digest scan |
|---|---|---|---|
| v0 | A CSV or export goes in, and a narrative HTML report with charts comes out | A research or finance task ends in a graded artifact | A scheduled sweep runs and files its report without anyone present |
| Example content | What's interesting and what changed | A DCF (discounted cash flow) model in .xlsx judged against a rubric | Weekly compliance scan, nightly data sync or daily digest |
| Official basis | data_analyst_agent cookbook | DCF example in the Outcomes and Skills docs | Scheduled-deployments docs and launch blog |

Scheduling enters each at a different stage. The recurring scan is scheduled from its v0. The data analyst gains a schedule later, as a weekly scheduled deployment against a fresh export, and the document-producing analyst can add a recurring refresh on a deployment. The bank credits the post "What's new in Claude Managed Agents" with announcing scheduled deployments, together with env-var vault credentials, in June 2026.

Grading follows a different order. A rubric is part of the document-producing analyst's v0, with file-based rubrics and pptx/docx variants listed as later steps. For the recurring scan, outcome grading per run is a next direction, alongside a limited-networking allowlist and webhook notifications.

The data analyst's remaining next directions concern where the report appears. It can live in Slack via the slack_data_bot pattern, or the founder's own app can embed the report.